`values.yaml` on Helm, or `docker-compose.yaml` together with `.env` on Docker Compose, are the files you need when adding a network forward proxy to a Claude Enterprise MCP tunnel whose files you already wrote. That is the case for a stack that is running and for a setup that failed. A brand-new install has a different requirement, which is ordering: work through the forward proxy setup first, and only then begin the Helm setup or the Docker Compose setup.